Headers arrive and then the request never completes: when this happens while polling Claude Managed Agents events, client settings are the wrong place to look. One probable explanation is that the request went to the streaming route, `GET /v1/sessions/{id}/events/stream`, which stays open by design. The other is a stall on the server. A hang of this kind on the paginated `GET /v1/sessions/{id}/events` should be reported.